**We never touch old messages, yet Claude Fable 5.1 keeps losing its earlier reasoning on turn two. Our system prompt includes today's time and the git status. Could that matter?**

It very likely does. With preserved thinking on the Claude API, a thinking block's `signature` is tied to the top-level `system` prompt and all messages before it. A value recomputed on each request changes that content, so blocks after the change are dropped or the request errors.

Check both `system` and the first user message for anything computed per request:

- date or time
- working directory
- an account or user line
- git status
- memory or instruction files re-read from disk
- feature flags
- model or client version strings
- a token or turn counter

Accidental ones, like a timestamp nobody needed, can simply be removed.